**We get the Batch API discount on our Messages API traffic today. If we migrate to Claude Managed Agents, that discount follows us, right?**

It doesn't follow you. The Batch API discount is a Messages API modifier that does not apply to Claude Managed Agents sessions. Sessions are stateful and interactive, and Managed Agents has no batch mode.

When you compare costs for the migration, price session tokens at the model's standard rates without any batch reduction, then add session runtime at $0.08 USD per session-hour. Prompt caching multipliers do apply to Managed Agents tokens identically, so caching repeated context remains a way to lower the bill. Tasks that aren't time-sensitive and don't need a session can stay on the Batch API.